Claude Tag read-only mode has no effect on how the Claude Tag API (beta, Claude Enterprise organizations only) answers requests. Each endpoint responds identically with the mode on and with it off. The setting appears in claude.ai as **API / Terraform read-only mode**, but the label can mislead: what it restricts is people making manual changes, while the API and Terraform are not limited.